The Server-to-Server OAuth token response in the Zoom plugin's Authentication Guide has four fields: `access_token`, `token_type` with the value "bearer", `expires_in` set to 3600 seconds, and `scope`, a string of scopes separated by spaces.

```json
{
  "access_token": "eyJhbGciOiJIUzI1NiJ9...",
  "token_type": "bearer",
  "expires_in": 3600,
  "scope": "meeting:read meeting:write user:read"
}
```

For User OAuth 2.0, the response to exchanging an authorization code contains these same fields and adds a `refresh_token`.